It is tempting to assume that Terraform deletes only what it created, but that assumption fails for Claude Tag channels. Take a Slack channel that was already set up in Claude Tag and later brought under Terraform. Its stored settings, its sessions, its memory, and its other Claude Tag data all go when the channel is removed, and the removal can't be undone. The action that triggers this loss is destroying the channel's `anthropic_beta_claude_tag_slack_channel` resource. The Claude Tag API is in beta, for Claude Enterprise organizations only.